**`BetaGoogleManagedProjectBucketReference` and `BetaGoogleManagedProjectEffectiveBucket`**

`BetaGoogleManagedProjectBucketReference` and `BetaGoogleManagedProjectEffectiveBucket` are objects in the Claude API's beta Data Controls API for Google-managed projects. Each describes a Cloud Storage bucket, named by the project that holds it and by its own name, and each has the same two fields:

```
bucket_name: string
project_number: string
```

`bucket_name` is the bucket's Cloud Storage name. `project_number` is the number of the Google Cloud project that holds the bucket, in decimal.